To show Claude Sonnet 5.5's reasoning and its answer while they are being generated, a Python program needs a stream of events to react to. Four kinds matter in the Claude Cookbook's extended thinking example: a block begins (`content_block_start`), a piece of content arrives (`content_block_delta`), a block ends (`content_block_stop`), and the message ends (`message_stop`). These come from `client.messages.stream` in the Anthropic Python SDK. Setting `"display": "summarized"` is needed to see reasoning text, because this model defaults to `"omitted"`, which returns empty thinking text.

```python
import anthropic

client = anthropic.Anthropic()
messages = [{"role": "user", "content": "Schedule five talks under these constraints."}]

with client.messages.stream(
    model="claude-sonnet-5-5",
    max_tokens=16000,
    thinking={"type": "adaptive", "display": "summarized"},
    output_config={"effort": "xhigh"},
    messages=messages,
) as stream:
    for event in stream:
        if event.type == "content_block_start":
            print("block started")
        elif event.type == "content_block_delta":
            print("piece received")
        elif event.type == "content_block_stop":
            print("block finished")
        elif event.type == "message_stop":
            print("message complete")
```